When developers sign in to Claude Code with email or claude.ai single sign-on (SSO), and costs are followed in a usage dashboard, the deployment is Claude for Teams or Claude for Enterprise. An organization on one of these plans also gets usage monitoring and team management. Availability is set by the list of countries that Anthropic supports, whereas the cloud provider options are offered in multiple regions of the respective cloud.